**`scan_id` on `claude_code_security_scan_run_updated`**

On the `claude_code_security_scan_run_updated` activity in the Compliance API feed (`GET /v1/compliance/activities`), `scan_id` is the tagged ID of the scan that the request named. Its meaning depends on the change. For an archive or unarchive, it can be any scan in the Claude Code Security scan run, not necessarily the run's canonical scan (the one with `run_index=0`). For a resume, it is the paused scan.